Site managers at a construction firm ask questions about a 300-page equipment specification through an internal tool that reaches Claude on Microsoft Foundry. To hold down cost and waiting time, the developer has been trimming the specification by hand, believing that reuse of repeated text requires going to Anthropic directly.

Prompt caching fits, and it needs no change of platform. The feature lets the API resume from a repeated prompt prefix, which reduces processing time and cost. On Microsoft Foundry it has status Available on the Messages API for all models. The same is true on Amazon Bedrock, Amazon Bedrock (bedrock-runtime), and Claude Models on Google Cloud (Google managed).

The Messages API requires opting in with `cache_control`, at the top level or on blocks. Here an explicit breakpoint belongs on the last block that stays identical across requests, before each manager's changing question.